**Worked example: the Claude memory tool and a customer service ticket**

This trace follows one exchange on the Claude API with the memory tool enabled. The tool, available on all Claude 4 and later models, gives Claude files that outlast a conversation. A user writes, "Help me respond to this customer service ticket." Before drafting anything, Claude asks to see its memory directory by emitting a `tool_use` block named `memory`, whose `input` carries a command and a path:

```json
{
  "type": "tool_use",
  "id": "toolu_01C4D5E6F7G8H9I0J1K2L3M4",
  "name": "memory",
  "input": {
    "command": "view",
    "path": "/memories"
  }
}
```

Claude has only made a request at this point. The application performs the listing against its own storage and answers with a `tool_result` block, copying the call's `id` into `tool_use_id`:

```json
{
  "type": "tool_result",
  "tool_use_id": "toolu_01C4D5E6F7G8H9I0J1K2L3M4",
  "content": "Here're the files and directories up to 2 levels deep in /memories, excluding hidden items and node_modules:\n4.0K\t/memories\n1.5K\t/memories/customer_service_guidelines.xml\n2.0K\t/memories/refund_policies.xml"
}
```

After the header sentence, each line of the listing gives a size, a tab and a path. Claude picks the relevant entry and issues a second `view`, this time with the path `/memories/customer_service_guidelines.xml`. The application's reply begins "Here's the content of /memories/customer_service_guidelines.xml with line numbers:" and continues with the file's lines, each preceded by a padded line number and a tab, as in `     1\t<guidelines>`.

With the guidelines read, Claude responds to the user: "Based on your customer service guidelines, I can help you craft a response. Please share the ticket details..." The whole sequence ran from user request to directory view, listing, file view, file contents and finally an answer informed by memory.